# Decision guide: shaping a `user_config` field in an MCPB v0.4 manifest

The `user_config` block of an MCPB manifest lists the settings that a user fills in when installing the bundle, which is a local stdio MCP server packaged with its runtime. Whatever the setting, three properties are required: `type`, `title` (the form label) and `description` (help text under the input). The questions below settle the rest.

**Is the value a path?** Choose `"directory"` or `"file"` as the type. Both render a native OS picker, and the manifest reference of the `build-mcpb` skill in the `mcp-server-dev` plugin recommends them over free-text paths for UX and validation. The other available types are `"string"`, `"number"` and `"boolean"`.

**Is the value a credential such as an API key?** Set `"sensitive": true`. The value is then kept in the OS keychain and masked on screen. The property is named `sensitive`; `secret` does not exist in the schema.

**Must the user supply it?** With `"required": true`, installation blocks until the field is filled.

**Is there a sensible starting value?** Put it in `default`, which pre-fills the input and supports `${HOME}`, the user's home directory, as in `"${HOME}/Documents"`.

**Can there be several values?** Setting `multiple` to `true` lets the user enter more than one, as an array.

**Is it a bounded number?** For `type: "number"`, `min` and `max` set numeric limits. This field starts at 50 and is bounded by 1 and 500:

```json
"maxResults": {
  "type": "number",
  "title": "Max results",
  "description": "Maximum items returned per query.",
  "default": 50,
  "min": 1,
  "max": 500
}
```